**Keeping earlier output when overwriting an async result**

Output can vanish from a Claude API conversation if an application overwrites a block carelessly. The risk appears when a Claude response is omitted from `messages`, the last `user` message carries partial output from an async tool call, and another result arrives, running or final. Write a single block that combines old and new output and uses the newer `status`. Phrases such as "so far" need no editing, since Claude is told the `status` of a late result by the API. This rule covers a replaced block that is a progress update.